An independent consultant who advises small supplement and device companies has no budget for new software this quarter, and he is tired of signing up for services and keeping track of logins and keys. He wants to search public regulatory and scientific records from inside Claude without any of that overhead.

The Arca FDA, Trials & PubMed plugin, which also goes by the name Arca Life Sciences, removes those steps. According to its Claude marketplace listing, it searches public regulatory, clinical and scientific records and cites the original sources. It is free, and it requires neither an Arca account nor an API key (the secret string many services issue to identify a caller). The consultant can add it to Claude from the listing and start searching. Its search is read-only and limited to records that Arca mirrors.